"The Founder's Playbook: Building an AI-Native Startup", a claude.com guide, examines three things for each stage of the startup journey (Idea, MVP or minimum viable product, Launch, and Scale). The first is what the stage looks like when AI is core to a company's technical and organizational development. The second is which tools are right for that phase. The third is how founders using those tools are compressing timelines.